**Listing Plugins without a beta header**

A Claude Enterprise organization (without HIPAA readiness enabled) can list its Plugins through the Claude API with no beta header at all, provided the request carries `anthropic-version`:

```bash
curl https://api.anthropic.com/v1/organizations/plugins \
    -H 'anthropic-version: 2026-10-21' \
    -H "Authorization: Bearer $ANTHROPIC_API_KEY"
```

The version header becomes mandatory whenever the beta header is left out. The optional beta header in question, which List Plugins (`GET /v1/organizations/plugins`) still accepts when a client sends it, is `anthropic-beta: ce-plugins-2026-09-01`.